**Which Turkish Airlines tool fits which travel task?**

The official Turkish Airlines MCP App for Claude lists eight tools. Its Claude marketplace listing on claude.com also describes what a user can do with the app directly inside Claude. The table pairs each described task with the tools whose names match it; the pairing is drawn from the names alone.

| Task described in the listing | Tool names that match |
|---|---|
| Search and compare flights | `search_flights`, `search_inbound_flights` |
| Check live flight status | `flight-status`, `flight-status-by-route` |
| Look up booking details | `get_booking_details` |
| Look up baggage allowance | `get_booking_baggage_allowance` |
| Browse city guides | `get_city_guide` |
| Discover promotions | `get_airline_promotions` |

Flight search and flight status each match a pair of tool names, while the remaining four tasks each match a single one. Together the six rows account for all eight tools.

The app's tagline, "Search flights, plan trips, and manage bookings", names three broad activities, and the longer description breaks them into specifics. For bookings, the specifics that the listing gives are lookups of booking details and of baggage allowance. Alongside these it names flight search and comparison, live status, city guides and promotions.

To start using the app, a person opens the Turkish Airlines page in the Claude marketplace and selects the "Add to Claude" button.